`rfq-to-quote` is a skill in the Claude for Manufacturing plugin that runs the whole chain from a customer's RFQ (request for quote) to a drafted quote. It reads the inquiry and its drawings, checks them against what the plant can build, drafts questions back to the customer and returns a provisional bid/no-bid. It then pulls cost history, routings and closed-job actuals, builds an internal estimating model in Fusion where connected, derives machine hours per operation with each hour's basis labelled, and drafts the quote with its cost basis shown.